**Q: Does every failed bucket registration mean a message to our Anthropic account team, or can I sort some out myself?**

Two of them you can fix on your own. When registering a Google Cloud Storage bucket for Enterprise Frontier Safeguards customer-owned storage (beta) through the Admin API fails, read `error.details.error_code`.

`unsupported_region` means the region needs to change. Use `us-east5`, or another region that **Connect storage** in the Claude Console lists.

`storage_already_registered` means your organization has already registered this bucket, so an External Storage (Anthropic's record of the bucket) exists. Find it with this request and carry on with its `id`:

```
GET /v1/organizations/external_storage
```